To illustrate when an agent should be chosen, Anthropic's create-cowork-plugin skill places short sample exchanges inside the agent's frontmatter. One of them covers a user with a large backlog:

```markdown
<example>
Context: User has a large backlog
user: "Prioritize my backlog for next sprint"
assistant: "Let me analyze the backlog using the ticket-analyzer agent to recommend priorities."
<commentary>
Backlog prioritization is a multi-step autonomous task well-suited for the agent.
</commentary>
</example>
```

Four parts make up the block: context, user message, assistant reply and commentary giving the reason. A companion block justifies the agent by noting that ticket triage needs systematic analysis across multiple dimensions. Both sit in the `description` field of the `ticket-analyzer` agent.